**User profile ID on requests**

A user profile's ID is what attributes a request when you provide Enterprise Frontier Safeguards (EFS) to your own customers, known as end customers. You send the ID of the relevant profile on each request to Claude. In a promptable offering, that is a profile belonging to the individual end customer. In a non-promptable offering on Claude Platform, it can be the shared profile marked as non-promptable, unless the customer is one who must be eligible and so has a separate profile.